**"The system prompt" in the agent-sdk-workshop README template**

"The system prompt" is the second subsection of "What to tinker with" in the agent README template of anthropics/agent-sdk-workshop. It lists specific things to tune in the agent's system prompt, meaning the instructions the agent is given. Every item carries a question to investigate, as the template's placeholders show:

```markdown
- [Specific thing to tune] — what changes?
- [Another specific thing] — does being explicit help?
```